The `quote-build` skill in Anthropic's Claude for Manufacturing plugin follows a cost buildup reference that opens with one rule: "Cost basis shown" is the whole point of the skill. Every line of a quote carries its source and its assumption. The reasoning is that an estimator will not trust, and cannot defend to a customer, a number with no derivation. A derived number is usable and defensible, and it can be handed to a manager without anyone re-deriving it.